The DigiCert revocation hosts (`ocsp.digicert.com`, `crl3.digicert.com`, and `crl4.digicert.com`) let Windows check whether the certificates that signed Claude Desktop are revoked. If they are blocked, Claude Desktop on third-party (3P) installs and runs without that check, and shell commands in tasks can take longer to start. Set the blocking rule to reject connections immediately. A firewall that drops the connections without an answer can make an install take several minutes.